# Review: a proposal to hand-write the schema for Claude's computer tool

**The proposal.** A teammate is adding computer use, the capability that lets Claude request actions on a computer interface, to a project using Claude with Amazon Bedrock. The plan reads: "Describe every mouse and keyboard capability in a long tool schema of our own, then send it to Claude with the user's message."

**What is right.** The request structure is correct. Letting Claude use a tool means sending a user message together with a tool schema, the description of the added functionality being exposed. Our weather tool already works this way. The server sends "What's the weather in San Francisco?" with the `get_weather` schema, Claude returns a `toolUse` request for `get_weather` with the location parameter, and our function fetches a result such as "Sunny" to send back.

**What to change.** The long hand-written description is unnecessary. Computer use is enabled with a special schema that stays minimal on the developer's side. Behind the scenes it is converted automatically into a detailed specification of every computer interaction capability Claude needs.

**Specifics.** The computer use lesson in the Claude Academy course "Claude with Amazon Bedrock" is written for the `computer_20250124` version of the tool. There, the small schema carries the display size. The `action`, `coordinate`, `duration` and `text` properties belong to the long schema produced by the expansion, so they are not ours to define.

**Requested revision.** Drop the custom capability list, and send the minimal computer tool schema, including the display size, alongside the user message.